At a publishing house on Claude Enterprise, an administrator named Farid borrowed a friend's script for filtering invitations by role. The friend runs a Console organization, so the script is full of names like `admin` and `developer`, and Farid wonders whether they carry over.

They don't, because the values that the `roles[]` filter accepts depend on the organization type. On the Claude API's List Invites endpoint, `GET /v1/organizations/invites`, a Claude Enterprise organization can supply `user`, `owner`, `primary_owner`, `membership_admin` and `managed`. Only `user` also appears in the list for Console and API organizations.

Farid rewrites the filter to find invites for owners and membership admins, repeating the parameter so that either role matches:

```
/v1/organizations/invites?roles[]=owner&roles[]=membership_admin
```